**Which event types and fields identify compaction in `client.beta.messages.stream(...)`? I tried `delta.text` for the summary.**

`delta.text` belongs to `text_delta`. For threshold compaction (beta, Claude Messages API, Python SDK), the start event has block type `compaction`, and the delta type is `compaction_delta`, with the summary in `delta.content`. Read it defensively as `delta.content or ''`:

```python
with client.beta.messages.stream(
    betas=["compact-2026-01-12"],
    model="claude-opus-5-6",
    max_tokens=16000,
    messages=messages,
    context_management={"edits": [{"type": "compact_20260112"}]},
) as stream:
    for event in stream:
        if event.type == "content_block_start":
            if event.content_block.type == "compaction":
                print("Compaction started...")
        elif event.type == "content_block_delta":
            delta = event.delta
            if delta.type == "compaction_delta":
                print(f"Compaction complete: {len(delta.content or '')} chars")
            elif delta.type == "text_delta":
                print(delta.text, end="", flush=True)
```

The `compaction_delta` arrives once and holds the complete summary.